**Q: I call the Claude Code CLI with `--system-prompt-file`. How do I separate fixed instructions from per-request text for caching when there's only one string?**

Put a line containing only `__SYSTEM_PROMPT_DYNAMIC_BOUNDARY__` between them. This works with both `--system-prompt` and `--system-prompt-file`:

```text
Label issues by component and severity.
__SYSTEM_PROMPT_DYNAMIC_BOUNDARY__
Customer plan: Enterprise.
```

Claude Code splits at the first such line into a static block and a per-request block, then removes the line. The marker line requires Claude Code v2.1.275 or later. Splitting needs v2.1.334 or later outside the Claude API and Claude Platform on AWS, or when pre-release capabilities are off.

In the TypeScript Agent SDK, prefer the array form, which carries the boundary without a marker line: `systemPrompt: [instructions, SYSTEM_PROMPT_DYNAMIC_BOUNDARY, ticketContext]`.